**Question:** My competitor check in Claude in Chrome runs reliably now. I'd like it to run automatically, ideally while my laptop is shut. How do I set that up?

**Answer:** You can schedule it, but it won't run on a sleeping machine. Open Claude Desktop and create a scheduled task containing the workflow's prompt, plus a line asking Claude to use Claude in Chrome. Set the task to require your computer. It works only while your computer is awake, with both Claude Desktop and Chrome open, so choose a time when all three conditions hold. If you have the extension's classic side panel, you can instead schedule a saved shortcut there by toggling on Schedule.